Dr. Okafor directs a network of outpatient clinics and is looking at Claude for her staff. Before going further, she asks her IT lead whether Anthropic has an offering set up for healthcare organizations and whether it will sign the agreement that her vendors usually sign.

Anthropic offers HIPAA-ready Enterprise plans. HIPAA is the United States law on health information, and these Claude Enterprise plans cover HIPAA compliance capabilities, healthcare configuration, and the availability of a Business Associate Agreement (BAA). An organization can request a BAA from Anthropic and execute it with Anthropic.

The IT lead has two things to follow up. One is the HIPAA-ready Enterprise plan and its healthcare configuration. The other is the BAA, which the clinic network has to request and then execute. Anthropic's certifications and compliance documentation are published separately in the Anthropic Trust Center.